Spending fewer read requests while keeping a local set of plugin archives current comes down to tracking version IDs. In the Claude Enterprise Plugins API, every download counts toward the read-request limit, and the files behind a given version ID never change, so each is fetched a single time. The signal to list a plugin's versions and look for gaps is an ID not seen before in one of two plugin fields: `served_version_id` or `latest_version_id`.